To get remote coding working quickly, Sam reused a small script that prints his personal Google token. His account also administers the company's production cloud projects.

```bash
#!/bin/bash
exec gcloud auth application-default print-access-token
```

This helper script shouldn't be used for Code sessions over SSH with Claude Models on Google Cloud (Anthropic managed). Unless a launcher starts the session, Claude Desktop passes the script's token to the host, and a token or file from a user's gcloud sign-in carries that user's other Google Cloud permissions.

For the helper script's token, and for a credentials file on the host, Sam should use an identity whose only role is `roles/claude.user`, such as a dedicated service account. That identity can still read and change resources in every workspace in the project. Claude Desktop also uses the helper script's identity for sessions on Sam's own device.